**Recipe: per-round reminders and status notices for a Python coding agent**

*Problem.* A coding agent on Claude Opus 5.6 should see a short reminder after each round of tools, plus an occasional status notice, without those texts accumulating in its input.

*Solution.* Use turn-scoped system messages, a Claude Messages API beta feature whose main use is exactly this kind of tool-loop reminder. After appending the `user` message with the `tool_result` blocks, append one `role: "system"` message per item with `clear_at` set to `"next_user_message"`. The code below uses the Python SDK, and `messages` holds the conversation so far, ending in an assistant turn that called a tool with ID `toolu_04`.

```python
messages.append({
    "role": "user",
    "content": [{"type": "tool_result", "tool_use_id": "toolu_04", "content": "..."}],
})
messages.append({
    "role": "system",
    "clear_at": "next_user_message",
    "content": "Request independent reads in one turn.",
})
messages.append({
    "role": "system",
    "clear_at": "next_user_message",
    "content": "The shell exited with status 137.",
})

response = client.beta.messages.create(
    model="claude-opus-5-6",
    max_tokens=4096,
    messages=messages,
    betas=["mid-conversation-system-clear-at-2026-08-21"],
)
```

*Discussion.* The call goes through `client.beta.messages.create`, with the beta name in `betas`. Both system messages come after the final user message, so the model receives both texts, the reminder first and the exit status second.

The code only ever appends. Reminders from past rounds stop rendering once a later user message exists, and they stay in the list untouched. Because the earlier messages never change, the prompt cache continues to match when caching is enabled, and on models with preserved thinking the later thinking blocks remain valid.

*Variation for Claude Sonnet 5.5.* That model might disregard a reminder that appears after every tool result. If you switch to `claude-sonnet-5-5`, append the standing reminder less frequently instead of on each round.